The status table in Anthropic's openshell-policy README records what ran and where. The demo against the Managed Agents API in `auto-within-ceiling` mode and the kill switch on live sessions ran only with an earlier version of the code, on an Apple-silicon Mac with Docker Desktop and a containerized gateway. The current code ran on Linux x86-64 with Docker Engine, against real sandboxes driven by `openshell sandbox exec` with the real prover. `make enforce-check` ran there over plain HTTP, because that network intercepts TLS.